**Q: What is the multiple-choice prompt that pops up in `/claude-api latency-optimize`, and what does "(Default)" mean on it?**

It is the restrictions step: one `AskUserQuestion` call, made once, after the findings in the first reply. It holds at most four questions, used with set wording and set options: whether cost per task can rise, how far quality can drop, which latency metric matters most, and which requests count (p50, p90 or p99). The first option of each question is labelled "(Default)".

You may see fewer than four. Questions that your request already answers, or that the code settles beyond doubt, are omitted, and the quality question is skipped when there is no eval. Nothing is asked if you want documentation only or have gone away.